# Worked example: two installs, one CA to retire

An administrator looks after an MCP tunnel in Claude Enterprise with two installs of the tunnel stack. One is synced by Argo CD under the name `mcp-tunnel`. The other runs on Docker Compose across a first host and one added host. Both are on release 3.0.0 or later, and neither uses the organization's own server certificate. The tunnel's page lists three certificate authorities (CAs) under **Certificates**, and she suspects that one is unused.

Only after she fingerprints both installs will she ask an Owner (a person with the Owner or Primary Owner role) to revoke anything.

**The Argo CD install.** Argo CD installs, like `kubectl apply` and Kustomize installs, take the Helm command. It pulls `ca.crt` from the secret named `mcp-tunnel` in the namespace of the same name:

```bash
kubectl -n mcp-tunnel get secret mcp-tunnel -o jsonpath='{.data.ca\.crt}' | base64 -d |
  openssl x509 -noout -fingerprint -sha256 | cut -d= -f2 | tr -d : | tr A-F a-f
```

**The Docker Compose install.** She signs in to the first host, not the added one, opens the deployment directory, and runs:

```bash
sudo cat data/ca.crt | openssl x509 -noout -fingerprint -sha256 | cut -d= -f2 | tr -d : | tr A-F a-f
```

**The comparison.** Each command prints a SHA-256 fingerprint, 64 hexadecimal characters long, that identifies the install's CA in the **Certificates** list. The two values match two of the three entries, so the third is the one she names in her request to the Owner.

Had she guessed and picked a CA still in use, requests on that install would have started failing the moment it was revoked. They would have kept failing until an Owner added the CA back or she replaced it on the install.